When a file that Claude edited earlier changes on disk, Claude Code passes Claude a note about it. The same channel delivers the list of skills available, the attribution lines used for commits and pull requests, whatever text a hook returns in `additionalContext`, your output style's instructions, and your CLAUDE.md files. All of this content reaches Claude as system reminders, which are messages Claude Code inserts into the conversation.